# Pre-release checklist for MCP connector requests

Run through these items before shipping code that calls remote Model Context Protocol (MCP) servers through the Claude Messages API. The connector is in beta. A request defines its servers in `mcp_servers` and configures each server's tools with an `mcp_toolset` object in `tools`.

**Checks that the API enforces**

- [ ] Each toolset's `mcp_server_name` equals the `name` of a server defined in `mcp_servers`.
- [ ] No server is left without a toolset, and none is referenced by two. The required count is exactly one.
- [ ] If the model is Claude Opus 5.6 or Claude Sonnet 5.6, server names pass the name check. An empty name, an overlong name, or one with an unsupported character (the colon in `localhost:8080`, for instance) produces a 400 response with error code `mcp_server_name_invalid`, and the message gives the limits.
- [ ] On those two models, the names inside any `mcp_tool_use` blocks (records of earlier MCP tool calls) that the application sends back pass the same check.

A short name such as `example-mcp`, built from ASCII letters, digits, hyphens and underscores, avoids the name error.

**A check that the API leaves to you**

- [ ] Every key in `configs`, the per-tool override object, is spelled as the server spells it. A tool name that the server does not have is accepted without error, since a server's tools can change. The following toolset therefore validates even if the real tool is `delete_all_events`:

```json
{
  "type": "mcp_toolset",
  "mcp_server_name": "google-calendar-mcp",
  "configs": { "delete_all_event": { "enabled": false } }
}
```

**An optional decision**

- [ ] If a prompt caching breakpoint is wanted for this toolset, add the `cache_control` object to the `mcp_toolset`. The field is not required.